# How to move Claude Desktop gateway sign-in to `external-idp`

Claude Desktop v2.7032.0 (2026-09-22) let the managed setting `inferenceCredentialKind` take the value `external-idp` for the gateway and Bedrock providers. Users sign in through the organization's OpenID Connect (OIDC) identity provider, and the app sends the token as the Bearer credential. On Bedrock the token goes to a token-validating proxy at `inferenceBedrockBaseUrl`, which is required there for this kind.

1. **Check versions.** Switch only once every desktop in the fleet runs 2.7032.0 or later. The release set no end date for the older spellings, and they keep working.
2. **Change the kind.** Where a gateway uses `inferenceCredentialKind: "interactive"` together with `inferenceGatewayOidc`, use `"external-idp"`. Releases from 2.7032.0 onward already read the original spelling that way.
3. **Replace the provider object.** Use `inferenceIdpOidc` with the `external-idp` kind in place of `inferenceGatewayOidc`.
4. **Replace the flow key.** Use `inferenceIdpAuthFlow`, together with `inferenceIdpOidc`, in place of `inferenceGatewayOidcAuthFlow`. Its values are `browser` and `broker`.

The names above are MDM keys, used for plist or registry deployment. In JSON for a local file or bootstrap remote configuration, the two new keys are `inference.credential.authFlow` and `inference.credential.oidc`:

```json
{
  "inference": {
    "credential": {
      "authFlow": "browser",
      "oidc": {
        "clientId": "<your client ID>",
        "issuer": "<your issuer>",
        "bearerTokenType": "access_token",
        "appendOfflineAccess": true
      }
    }
  }
}
```

`bearerTokenType` accepts `id_token` or `access_token`. The `oidc` object also shipped with the strings `authorizationUrl`, `tokenUrl`, `scopes`, `resource` and `additionalRedirectReferrerHosts`, the integer `redirectPort`, and `redirectHost` (`127.0.0.1` or `localhost`).